`ProspectorCompany` records, which represent net-new companies in Common Room, accept firmographic and technographic filters only, meaning filters on company attributes and on the technology a company uses. `Organization` records, which represent accounts already in Common Room, support all firmographic filters plus signal-based, score-based, segment-based and CRM filters. These filter sets are given in the Prospector usage guide of the Common Room plugin, a partner-built plugin in anthropics/knowledge-work-plugins.